A sales-coaching app serves all its business clients from one Microsoft Foundry subscription. Its developer expects to route a single approved client's calls to a no-storage lane, the way the Claude API setup uses two workspaces, one with zero data retention (ZDR) and one with 30-day retention.

Cloud platforms can apply ZDR more broadly than that. On Claude Models on Google Cloud (Google managed), Amazon Bedrock and Microsoft Foundry, ZDR can cover the whole account, project, or subscription. If it covered the app's shared subscription, end customers whom Anthropic hasn't approved would fall under it too.

On all three platforms, the vendor asks its account team how to send the traffic of approved end customers. The developer should raise this early, since the account team is also the contact before accepting the Platform Zero Data Retention terms and the one who links a Foundry organization.